**Why is Connect role greyed out?**

*I filled in the ARN and hosts in Claude Tag's Connect an AWS role dialog, but the button won't activate. What did I miss?*

**Connect role** stays disabled until you select the checkbox **The role's trust policy requires the subject prefix shown above**. Check your IAM trust policy before selecting it. The **Subject prefix** is the organization-specific start of the subject (`sub`) in every token Claude presents. Select the box only if the policy pins `sub` to one or more full subjects under that prefix, or to the prefix followed by `*` under `StringLike`, as here with a sample organization ID:

```json
"StringLike": {
  "identity.anthropic.com/agents:sub": "wimse://identity.anthropic.com/org/org_01Hx7rQkPzT9sN3mVbJw2eYd/agent/*"
}
```

All organizations share the same issuer and audience, so the `sub` condition alone limits the role to yours.